**I dropped `--configure-git` from my self-hosted runner to get rid of the `Claude-Session:` line in commit messages, but it still appears. Why?**

That flag isn't what produces it. On a self-hosted runner, Claude Code instructs Claude to end its commit messages with a `Claude-Session: <url>` trailer whether or not `--configure-git` is set. The trailer that the flag does control is `Co-authored-by:`.

To turn off the `Claude-Session` instruction, set `attribution.sessionUrl` to `false` in `~/.claude/settings.json` on the runner host, then restart the runner. Both steps are part of the change. You can put `--configure-git` back if you want the runner to write the commit identity and signing config. Self-hosted environments are in public beta on Team and Enterprise plans.